Greenhouse growers get two things from one farming product: Claude drafts a friendly weekly summary, and Claude rewrites watering schedules for 300 zones at once, replacing the old ones. The developer wants to know where an extra safety check is worth building.

In Agent Skills, which package instructions and scripts for Claude, that check is a verifiable intermediate output, also called plan-validate-execute. Claude writes a structured plan, and a script validates it before execution. The pattern is meant for four kinds of work: batch operations, destructive changes, complex validation rules, and high-stakes operations.

The schedule rewrite is a batch operation, it overwrites existing data, and crops depend on it, so it qualifies several times over. Its Skill should follow analyze → create plan file → validate plan → execute → verify. The weekly summary matches none of the four cases.